Connecting Claude to outside tools and services is the job of MCP (Model Context Protocol) servers, and deciding which ones suit a codebase takes both a starting list and some research. The starting list of common servers lives in `references/mcp-servers.md`, and the research step is web search, which that file tells Claude to use for servers tied to a project's own services and integrations. The file belongs to the claude-automation-recommender skill, part of the Claude Code Setup plugin (`plugins/claude-code-setup`) in the anthropics/claude-plugins-official repository on GitHub.